Dozens of projects clutter the Claude Enterprise workspace of a team that builds a flight-delay notification service. One developer jumps between them by typing project names into the lookup box, and on his phone he uses the search panel in the side menu. He expects the company's own encryption key to cover those keystrokes.

These lookups are an exception to a customer-managed encryption key (CMEK). Search boxes that find items such as projects, artifacts, or members by name send the typed terms in the request URL, on the web and in the apps. The terms might be recorded in logs outside the key. The side-menu search panel in the Claude mobile apps is one of these boxes.

He should treat a name typed there as text that might be logged outside the key. The app updates that keep terms out of the URL concern chat search.